**Limits of a Claude Tag allow entry in Anthropic-hosted environments**

An allow entry is a Bundle's domain entry whose `action` is `{"type": "allow"}`, managed through the Claude Tag API (beta, Claude Enterprise organizations only). It lets matching requests through, but in an environment that Anthropic hosts, it can't give Claude access to three things:

- HTTPS on a port other than 443
- A non-HTTP protocol, such as SSH
- A private network address